**An environment variable changes between request and run**

A command that depends on an environment variable is waiting for you to allow it. During the wait, a different call sets that variable to a new value, so the command runs against the new value once you say yes. Files and the working directory can shift the same way. Your approval vouched for the call's input alone, which is the scope of a confirmation for async tools (tool calls made from scripts) in Claude Managed Agents, a beta feature.